**I left our Enterprise org's default model out of `availableModels` in Claude Code's managed-settings.json, so the CLI can't start on it. Correct?**

Not on its own. If `managed-settings.json` specifies an `availableModels` list that doesn't contain your organization's default model, the Claude CLI bypasses `availableModels` and starts on the selected default model anyway. That default is the model chosen in Organization settings > Models.

The exception is `enforceAvailableModels`. The bypass happens unless `enforceAvailableModels` is set, so set it if you don't want the CLI to bypass your list. Keep in mind that a `managed-settings.json` file applies only to sessions running on the device that has the file. For consistent behavior across Claude Code surfaces, Anthropic recommends setting the default in Organization settings > Models alone.